**Q: I manage developer machines and like to know what lands on them. Where does Claude Code put the thing that handles its `claude-cli://` links? Anything system-wide?**

Nothing system-wide. When Claude Code registers its handler for `claude-cli://` deep links, the URLs that open a Claude Code terminal session, it writes to user-level locations only. The location depends on the platform:

- **macOS:** `~/Applications/Claude Code URL Handler.app`
- **Linux:** `claude-code-url-handler.desktop` under `$XDG_DATA_HOME/applications`, which defaults to `~/.local/share/applications`
- **Windows:** `HKEY_CURRENT_USER\Software\Classes\claude-cli`

The entry is written when someone sends anything to an interactive `claude` session, or starts agent view (such as with `claude agents`) in a trusted folder.